# How to export a spend report on a Claude Team or Enterprise plan

The spend report is a CSV file that shows token usage and estimated spend per user and per model for a period you choose.

**Steps**

1. On the Analytics Overview page, scroll down to "How much is Claude costing?".
2. Click "Export spend report".
3. Pick a period: MTD (month-to-date), Last Month, Last 90 Days or Custom.
4. For Custom, set start and end dates. The range reaches back at most 90 days, and the newest data is yesterday's.
5. Click "Download".

**What you get**

A row stands for one person's use of one model. Spend in that row is summed over the whole date range you selected, so a Last 90 Days export doesn't split a person's spend by day. The identifying fields are the user's email, the account UUID, the product, the model and the model family. Product values include Chat, Claude Code, Cowork and Office Agents, which combines usage from the Claude add-ins for Excel, PowerPoint and Word.

**Before you share the file**

Spend data refreshes once a day and runs one day behind, so today's activity is absent. Check the type of Enterprise plan as well. On a usage-based Enterprise plan the export holds the organization's full usage. On a seat-based Enterprise plan with usage credits enabled, it reflects only the spend that goes beyond the seat allotment.